# Worked example: from a general channel to green CI with Claude Tag

Priya notices a bug report about the data pipeline in her company's general Slack channel. The code belongs to the team in `#data-platform`, so she uses the `!fork` command of Claude Tag to fork the thread into their channel. First she confirms the conditions: both channels are public, and she and Claude are both in `#data-platform`. She puts the fix request in the fork itself:

```text
@Claude !fork #data-platform in acme/data-pipeline, reproduce the bug described in the linked thread, fix it, and open a draft PR. Done means CI is green and the PR links back here.
```

The code owners can now watch the work unfold in their own channel. People in the general channel aren't cut off, because the original thread gets a link they can follow.

Later that day Priya is waiting on a different pull request, number 482, which a colleague opened by hand. Claude Tag can watch an existing pull request whether a person or Claude created it, so she stops refreshing the GitHub page and writes:

```text
@Claude watch PR #482 in acme/data-pipeline. When CI finishes, post the result here, and tag me if anything failed.
```

Claude subscribes to that pull request and posts in Slack when its CI status changes. The last clause of her message works as a filter. A passing run is reported quietly in the thread, and Priya is tagged only when something fails.